`kms:DescribeKey` falls outside the compartment ID list in Anthropic's sample AWS KMS key policy for a customer-managed encryption key (CMEK) on Claude Platform on AWS. The statement that allows it carries just an `ArnLike` condition on `aws:SourceArn`. To restrict this call by workspace, change the `aws:SourceArn` value in both service principal statements to a JSON array of full workspace ARNs. Include each workspace that uses the key already. The `StringEquals` entry holding compartment IDs becomes optional after that change. Each array element has this form:

```text
arn:aws:aws-external-anthropic:<REGION>:<AWS_ACCOUNT_ID>:workspace/<WORKSPACE_ID>
```